**What a trial on a live repository leaves behind**

Build output may appear in its usual location after a first trial of the Code Modernization plugin on a live repository. It comes from a smoke test that compiles a single file and, if a build system exists, also restores and builds one small project. That smoke test is part of `preflight`. Source files themselves are left unmodified by both `preflight` and `assess`.